Network management systems can keep an organization's Claude IP allowlist current on their own, with no manual edit in settings for each change. They can pull the list to audit it, drop ranges that have fallen out of use, or add the address that an office has just moved to so that an active allowlist stops blocking its requests. They work on the list that also appears in Claude Console or claude.ai settings. The feature that provides this is the set of beta IP allowlist endpoints in the Admin API.